Topaz upscale (`topaz-video-upscale`) should run once, after the final concat, and never per segment, according to the instructions that the QuickDesign skill in the claude-plugins-community repository gives Claude. The concat is the step that joins separately generated segments into one video. The order is to generate the segments at native resolution, concatenate them, and then upscale the joined file. The skill gives two reasons: per-segment upscaling wastes credits, and it can introduce quality mismatches between segments.